**modernize-assess outside a git repository**

The modernize-assess command in the code-modernization plugin tells Claude to look for `.svn`, `.hg` and `CVS` as well as git, since a `.gitignore` protects nothing under another version control system. If credentials were found and there is no git repo, Claude refuses the `--show-secrets` flag, which would otherwise add raw credential values to the inventory. It writes `SECRETS.local.md` to `~/.modernize/$system/` (with `$system` being the system's name) and tells the user where the file went and why.